A library consortium's developer connects Claude in Slack to the catalog system by adding a credential from a script. The response is `403` with `remote_sessions_not_enabled`, which surprises him because the script starts no session and had just dropped an unused plugin successfully.

The script is changing a Claude Tag Bundle, whose contents are instructions, repositories, plugins, credentials, and domain entries, through the Claude Tag API (beta, Claude Enterprise only). The code describes the organization as a whole: it is not enabled to run Claude's sessions in the cloud. Such an organization can get this `403` when a request adds to a Bundle, while requests that only remove are allowed.

Because adds can be refused, he might be unable to restore the dropped plugin, so further removals deserve a pause. A request that mixes adding and removing is refused whole. The Anthropic account team can tell him what the organization can change.